Webhook failures caused by an unusable key normally end when Anthropic regains access to the key, but one action removes that recovery. If the default workspace's customer-managed encryption key, on which your organization webhook endpoints depend, is deleted in your KMS (key management service), failed deliveries and failed requests never clear. Starting over with a new endpoint isn't possible either, as no further one can be created. This holds for organization webhooks on the Claude API, which are in beta.